A product manager keeps hearing secondhand that "customers want this feature," with no idea who said it or how much revenue is at stake. OpusClip's call intelligence workflow in Claude Code, described in Anthropic's case study, addresses that gap. Feature requests surface with exact customer quotes and deal sizes attached, and they are automatically mapped to Linear tickets. Other teams benefit too: product marketing receives competitive intelligence from calls it was never on, and the BDR (business development rep) team gets ICP (ideal customer profile) patterns distilled from conversations it didn't have. Franz-Josef Schrepf, Head of Enterprise Revenue and Partnerships, described his own share: "Claude will feed back the top 10 decisions I need to make this week, flag topics for my 1-on-1s with team members, and surface cross-functional updates."